Priya, a freelance developer, notices on a Monday morning that her small translation app seems to have made calls to the Claude API over the weekend, when nobody was using it. She can't prove that someone else has her API key, the secret credential her app uses to call Claude, and she is tempted to watch it for a few more days before acting.

Anthropic recommends against waiting. Suspicion alone is enough reason to revoke the key immediately. Revoking means deleting it in the Claude Console: Priya logs into her account, goes to the API keys page at platform.claude.com/settings/keys, clicks the three horizontal dots next to the suspect key, and selects "Delete API key." She can then make a replacement with the "Create key" button on the same page and store it somewhere secure.